**The "Break map" check in the merge step**

The "Break map" is a part of `PLAN.md` in Anthropic's single-agent-loop-kit. Before merging two subagents, Claude is told to read it for the rows this kind of change can cause. If a chain or a break that the change touches has no eval task, Claude stops and says so. The two gaps are treated differently: a chain needs its task before the change, while a gap in the break map is the person's call. The kit's reason is that "A change measured on an eval that cannot see its chains has not been measured."